The website for a tabletop-game story generator still lives at the free address that its hosting service handed out, shared with every other site hosted there. Its creator now wants players' studios to cover their own Claude usage and wonders whether that address will do.

It won't. A Linked billing app (Claude Platform OAuth, in beta) lets customers link their organizations so that Anthropic charges them for the requests billed to them, and publishing one requires a homepage on a domain of the developer's own. A hosting service's shared domain doesn't qualify. The creator sets the homepage in the Claude Console, either in the **Prove your domain** checklist step on the app's page or on the **Appearance** tab. He must also be able to edit that domain's DNS records, unless his organization has already proven the domain.